A media conglomerate's settings viewer shows where each Slack channel's Claude settings come from. For the company-wide help channel, a setting's source is labeled `slack_workspace`, but fetching that source's ID returns `404`, and the developer suspects a broken reference.

An Enterprise Grid, Slack's grouping of several workspaces under one company, can explain it. In the Claude Tag API, a beta for Claude Enterprise organizations only, a channel shared with a whole Grid can be stored under the Grid's Slack ID, which starts with `E`. Such a channel inherits any settings that an owner stored on the Grid itself. A setting's source names them as a `slack_workspace`, but Get Slack Workspace returns `404` for that source's ID.

Those settings are found in claude.ai. When the channel's `slack.workspace_id` starts with `E`, the viewer can treat this `404` as expected and direct the reader to claude.ai.